**Values that come from the identity provider's app registration for Claude for Government**

Registering Claude for Government in an identity provider that supports OpenID Connect (OIDC) yields an application ID, and the provider also generates a secret for that application. A tenant administrator enters both in the OIDC form under Identity and access. The secret cannot be read back there once saved, because it is stored securely and not displayed again. It goes in **Client secret**, and the application ID goes in **Client ID**.